Getting to a flagged agent's findings is the opening move when risk detection raises a flag in Claude Managed Agents. The findings are arranged according to the session that they belong to. An administrator who has the email at hand can get there with a click on **Review flagged agent**; without using the email, the route is to select the risk on the **Risk detection** page.